Two engineers at a property-listing company disagree about how much of their description writer can move from the back end into a new macOS 27 app written in Swift. One of them assumes that all of it can.

The app would call Claude through Claude for Foundation Models, a beta Swift package that exposes Claude inside Apple's Foundation Models framework. It carries only what Apple's provider protocol can represent. The features left out include:

* prompt caching controls (caching is applied automatically, with no setting for cache TTL or breakpoint placement)
* stop sequences
* batch processing
* the Files API
* token counting
* beta headers

This list gives examples and is not exhaustive: any other feature without a representation in Apple's protocol is missing too. Conversational work, streaming, `@Generable` structured output and tool calling can live in the app. For direct Messages API access in another language, the engineers keep using the Client SDKs.